`instructions` is a read-only String attribute of the `anthropic_beta_claude_tag_bundle` data source in the Anthropic Terraform provider. It holds instructions for Claude attached to a Bundle, the named set of access Claude can use in a Slack channel or Slack workspace. Those instructions are added to the instructions of every session that can use the Bundle. When the Bundle has no instructions, the attribute is null.